Removing a collaborator, an invitation, or an approved domain on Padlet through Claude is irreversible, and so is deleting a comment, an automation, or a custom field. Because these few operations carry a destructive annotation, the assistant asks the user to confirm first. Posts and sections are handled differently: their deletions are soft-deletes, which a dedicated restore tool can undo. The Claude marketplace listing of the Padlet connector describes both behaviors.